Budgeting for a classics-homework helper, a founder multiplies the number of questions by one output token, since each answer is a single letter and the reasoning field in the logs is blank. Real usage comes in far higher.

The blank field doesn't mean that thinking was free. In a Claude Messages API response, the `thinking` field of the `thinking` block is empty when the request didn't ask for a summary of the thinking. The thinking is still billed as output.

A request asking `claude-opus-5-6`, which has thinking on by default, for the letter of the Latin word for ant returned `C` with this usage:

```json
"usage": {
  "input_tokens": 95,
  "output_tokens": 31
}
```

That is 31 output tokens for one visible letter. The founder should estimate from `output_tokens` and not from the reply's length. Setting a lower effort level uses fewer tokens.